Telling a coordinator agent when to launch a workflow run for many-piece work takes a line in its `system` prompt naming the tasks that qualify. The capability behind it, dynamic workflows in Claude Managed Agents (beta), is already active by default for the `multiagent_20261001` type, and keeping it enabled is recommended. These Python SDK arguments to `client.beta.agents.create()` pair the prompt line with an explicit setting:

```python
system="When there are hundreds of documents to review, start a workflow run.",
multiagent={"type": "multiagent_20261001", "workflows": {"type": "enabled"}},
```